**We ran risk detection for a month without mail configured. Now that `mail` is set, I'm bracing for a flood of backlog alerts. True?**

No backlog is coming. On a self-hosted Claude Managed Agents server, risk detection never emails about sessions that a daily check found while the server had no `mail` settings. Don't wait for your inbox to surface that month's sessions.

From now on, an email about flagged sessions goes out when a daily check finds new high-risk ones. Sessions that you dismissed follow their own rule: risk detection emails about a dismissed session only if a later review flags it again. To confirm that the new settings work without waiting, send a test email.